A computer science student's final project is a complete to-do tool that lives inside team chat: people add jobs, hand them to others, set deadlines and mark them done. She wants to see how a whole application fits together, beyond a single command.

The Team Chat samples reference in the Zoom plugin (Anthropic's knowledge-work-plugins repository) describes `task-manager-sample`, at github.com/zoom/task-manager-sample, as a full-featured task management application with CRUD operations, meaning create, read, update and delete. Beyond those four operations on tasks, it lists task assignment, due date tracking, status management and persistent storage.

Those features line up with what her project needs. The reference recommends this sample for learning full application architecture, and its overview table lists it as Node.js, Advanced, and best for a full CRUD application.